So that the branch stayed exactly what was scored (commit 52251d4), the person directing the support-desk as-tool run in Anthropic's single-agent-loop-kit asked on 2026-10-09 to leave the old delegation route in place. That departs from step 4 of the kit's process, which calls for deleting the old route after a change to call a subagent as a tool is kept. The router's enum of agents has dropped `diagnostics`, but two pieces in `app/orchestrator.py` remain functional for it: the `delegate` dispatch and `run_subagent`.